**Questions and answers about the IPGeolocation.io MCP Server**

*Who is behind it?*
It comes from ipgeolocation.io and is described as that service's official MCP server. An MCP (Model Context Protocol) server offers named tools for Claude to call.

*Where can it be found?*
The Claude marketplace on claude.com lists it among its plugins. The page is https://claude.com/marketplace/plugins/ipgeolocation-io-mcp-server, and the server can be added to Claude from there through the "Add to Claude" link.

*Is it limited to paid API plans?*
No. The IPGeolocation.io MCP Server supports both kinds of API plan, free and paid.

*Which tools have IP in their names?*
Three do: `lookup_ip`, `bulk_lookup_ip` and `get_my_ip`.

*What other lookup tools are there?*
Four further tools share the `lookup_` prefix with `lookup_ip`. They are `lookup_company`, `lookup_currency`, `lookup_network` and `lookup_asn`, where ASN stands for autonomous system number. With the three IP-named tools, they make a group of seven IP and lookup tools:

- `lookup_ip`
- `bulk_lookup_ip`
- `get_my_ip`
- `lookup_company`
- `lookup_currency`
- `lookup_network`
- `lookup_asn`

*Does each lookup tool have a bulk-named counterpart?*
Within this group of seven, only `lookup_ip` does, in the form of `bulk_lookup_ip`. The company, currency, network and ASN lookups have no tool with "bulk" in its name.